`tool_use` and `thinking` blocks cannot be partially recovered when a Claude Messages API stream is interrupted. They are two of the content block types that a single message can contain, alongside `text`. If the error arrives while one of them is still streaming, the incomplete block can't be continued. Streaming can be resumed from the most recent `text` block. A stream with structured outputs or strict tools is handled differently: its partial output is discarded and the request is sent again.